A platform engineer at a publishing house is writing a cleanup script and has two kinds of identifiers in a spreadsheet: some start with `plugin_` and some with `rbac_group_`. He isn't sure which goes where in the URL that clears an install rule.

The Remove Plugin Installation Setting endpoint of the Claude Plugins API, available to Claude Enterprise organizations only, takes two path parameters:

```
DELETE /v1/organizations/plugins/{plugin_id}/installation_settings/{target}
```

`plugin_id` is the ID of the Plugin and carries the prefix `plugin_`. `target` says whose setting is removed, and it has two forms. The literal word `organization` removes the Plugin's organization-wide setting, which returns the Plugin to its marketplace's default. An RBAC Group's ID, prefixed `rbac_group_`, removes that group's own setting. His `plugin_` values therefore fill the first slot, and his `rbac_group_` values fill the last.